# `resumption` on the token-counting endpoint

`resumption` is an optional parameter that the Claude API's beta `POST /v1/messages/count_tokens` endpoint accepts so that a developer can count the request that continues a paused turn. One condition applies: the counting request must match the paused request in the fields that this endpoint accepts. The count includes the block that the resumption token stands for, and the act of counting does not use the token up.